**Which headers do the SDKs and `ant` add for me on EFS storage calls?**

*I'm porting cURL commands for Enterprise Frontier Safeguards customer-owned storage to TypeScript. Do I have to carry over all the headers by hand?*

Mostly not. The Anthropic TypeScript SDK attaches your credential and the `anthropic-version` header for you. On External Storage requests it also adds `anthropic-beta: efs-2026-10-01`, the beta header for Enterprise Frontier Safeguards (EFS), which is in beta. An External Storage is the Admin API's term for Anthropic's record of your bucket, as opposed to the bucket itself.

The `ant` CLI and the Python, C#, Go, Java, PHP, Ruby and Rust SDKs handle these headers the same way. One exception needs your attention: workspace requests that set `inference_data_privacy` don't get the beta header automatically, so supply `efs-2026-10-01` yourself on those.